Two different views in Claude Code deal with "tasks", and they answer different questions. To find out which shells and subagents are running, use `/tasks`, the background-task view. To see how Claude has broken a multi-step job into steps, and which of those steps are pending, in progress, or complete, look at the checklist Claude writes for itself in sessions with the task-tracking tools. That checklist is called the task list.